An HR team that wants Claude to produce a full offer letter for a new hire, with pay details and employment terms written out, can use a slash command from Anthropic's `human-resources` plugin in the `anthropics/knowledge-work-plugins` repository. The user types the command followed by the job's role and level, matching the hint declared in the skill's frontmatter:

```
name: draft-offer
argument-hint: "<role and level>"
```

That command is `/draft-offer`, and its documented invocation is `/draft-offer $ARGUMENTS`.